In the backend of a strength-training plan generator sits a hand-built counter that stops work for a gym once its monthly charges pass a threshold. The gyms pay for their own Claude API usage through Linked billing, a beta feature of Claude Platform OAuth in which customers link their organizations to an app and the app bills requests to them.

Linked billing has this limit built in. Each customer sets a spend cap for the app, which bounds what the app can bill that customer in a month. The approval page words it as a "monthly spend limit." While the app's status is **Testing**, **In review**, or **Not approved**, a gym that links must set a cap, and $50 USD is the ceiling. After the app goes live, the cap becomes optional and has no practical maximum.